Two limits govern what a user can do with one inventory management integration in Claude, according to its Claude marketplace listing. Deleting records is not possible, and a user's viewing and editing are bounded by the permissions that person holds in Katana. The listing calls this being permission-aware, and the integration it describes is Katana Cloud Inventory.